A sales manager at a staffing agency had watched last year's carefully ranked spreadsheet go unopened by the reps it was meant to help. Travis Bryant, Head of US Mid-Market GTM at Anthropic, took one more step after Claude Cowork scored his 4,000 accounts: he asked it to build an interactive dashboard from the results. Each account executive (AE) clicks into their territory's pie slice and sees their accounts ranked by score, along with the rationale generated for each scoring dimension. Hovering over an account surfaces potential use cases and comparable case studies for prospecting. In Bryant's words, "The dashboard turned the scores from a data exercise into a working sales tool."